**Q: I'm new to in-house work and have never seen an investigation memo. What outline does Anthropic's employment-legal plugin use?**

The plugin's internal-investigation skill supplies a template that it describes as following standard internal investigation memorandum practice. At the top is the work-product header, which differs by user role. A heading block follows with the status PRELIMINARY DRAFT, and the To and From lines are left for the attorney to fill in. The body runs in this order:

1. Executive Summary
2. Background and Scope
3. Methodology
4. Factual Findings
5. Credibility Assessment
6. Relevant Policies
7. Conclusions
8. Recommendations
9. Appendix A: Chronology of Events
10. Appendix B: Documents Reviewed